**New to this: our app never records token counts from Claude API calls. Is adding that worth a ticket, given it saves nothing by itself?**

Yes, add it. Logging `response.usage`, the token usage returned with each response, is treated as a free win in its own right, in the same group as changes that don't touch output quality, and it deserves its own diff. Its value is measurement. If usage and cost reports aren't available to you, those logs become the channel through which you measure every cost change that follows, whether that is prompt caching or trimming input. An eval runner relies on the same data: it records each output together with `response.usage` in order to report cost per task.